Archiving a memory store in Claude's beta Memory Stores API takes a POST to a path ending in `/archive`, namely `POST /v1/memory_stores/{memory_store_id}/archive`. Deleting a store is handled by a different endpoint, which uses the DELETE method on the store's own path with no suffix: `DELETE /v1/memory_stores/{memory_store_id}`. The API keeps the archive and delete operations separate.